**Looking for something like `"optional": true` to put on a parameter in my Claude API tool. What's the syntax?**

You mark a parameter as optional by omission. Inside `input_schema`, the `required` array names the mandatory parameters, and anything left out of it is optional. This schema from a `get_weather` tool defines two properties but requires one:

```json
"input_schema": {
  "type": "object",
  "properties": {
    "location": {"type": "string", "description": "City and state, e.g., San Francisco, CA"},
    "unit": {"type": "string", "enum": ["celsius", "fahrenheit"], "description": "Temperature unit"}
  },
  "required": ["location"]
}
```

With `"required": ["location"]`, `location` is mandatory and `unit` is optional. Reserve `required` for parameters that are truly required, and give the remaining ones defaults.